When Claude in Slack asks for a pause of a few seconds, the fix is to wait the time it names and send the message again. No usage was charged for the blocked request, and a higher monthly spend limit would not help. If it happens frequently, the organization's account team is the contact. The cause is one of Claude Tag's throughput limits, which Claude reports either as the session rate limit or as being rate limited delivering a message.